Supported attachments, in the Claude Tag API, are the places a Bundle can be attached while staying changeable through the API. Four kinds qualify: channels, group direct messages, workspaces, and the organization's Slack defaults, which is Claude Tag's **Slack** page in claude.ai. A channel rule, the mechanism that applies a Bundle to channels by name, also leaves the Bundle changeable. The API is a beta and is available to Claude Enterprise organizations only.